Turning on Enterprise Frontier Safeguards (EFS) through the Admin API leaves user profile creation to you if your Claude Platform application has no approved profile. The same holds when the Claude Console never put the question about your end users. To get one profile covering the whole application in either case, create an `application` user profile and then ask for its EFS approval.